While building a small HTTP wrapper for her team, Fatima reaches the call that lists the jobs in an environment. She has the URL and the credential, and she wants to know which extra headers the request can carry and what values to fill in.

The call is the beta List Work Items endpoint of the Claude API, `GET /v1/environments/{environment_id}/work`. It accepts two optional headers: `anthropic-version`, a string, and `anthropic-beta`, an array of `AnthropicBeta` values. Anthropic's examples send `anthropic-version: 2026-10-21` and `anthropic-beta: managed-agents-2026-04-01`, and they do so on the Claude API, on Claude Platform on AWS and on Claude Models on Google Cloud (Anthropic managed) alike. Fatima sets her wrapper to match:

```bash
curl https://api.anthropic.com/v1/environments/$ENVIRONMENT_ID/work \
    -H 'anthropic-version: 2026-10-21' \
    -H 'anthropic-beta: managed-agents-2026-04-01' \
    -H "Authorization: Bearer $ENVIRONMENT_KEY"
```

At `api.anthropic.com` the bearer token is the environment key, and a Claude API key is rejected.